An Owner, meaning a person with the Owner or Primary Owner role, does the claude.ai work when a Claude Enterprise MCP tunnel is removed. That work starts at **Organization settings > Connectors** (https://claude.ai/admin-settings/connectors), where the Owner removes each custom connector that points at the tunnel domain. This step has to be finished before anyone stops the tunnel stack.